**Does self-hosted Claude Managed Agents 0.20.0 send any new headers downstream? Our model gateway has a strict allowlist that I last updated for 0.18.0, and `traceparent` is already on it.**

One to add if you export traces: `tracestate`. In release 0.20.0, a server with trace export forwards the caller's `tracestate` header together with `traceparent`, which is a change from 0.18.0.

Allow `tracestate` on your gateway, and do the same for any MCP server that rejects unknown headers. This change is tied to trace export, so it concerns deployments that export traces. Update the allowlists while the old release is still running.